Marketplace and plugin installs in Claude Code became stricter in version 2.1.323. An install now fails when a git submodule isn't on the commit that its repository records. Reporting changed too: when a plugin's install command writes to stderr, both of these show a warning instead of success.

```
claude plugin install
/plugin
```